Setup does not need repeating after an update to the Product Counsel plugin in anthropics/claude-for-legal: a single run is enough, since the stored configuration survives plugin updates. That configuration, produced by the plugin's cold-start interview (its first-run setup command, `/product-legal:cold-start-interview`), lives at this path:

```
~/.claude/plugins/config/claude-for-legal/product-legal/CLAUDE.md
```